**Practice problems: session budget arithmetic in Claude Managed Agents**

A session budget in Claude Managed Agents caps list cost, the total of what a session consumes at public list rates.

**Problem 1.** A session has run for 5 hours, made 300 web searches, and used tokens worth $8.10 at its served model's list price. What is its list cost?
*Solution.* Searches cost $10 per 1,000, giving $3.00. Running time costs $0.08 per hour, giving $0.40. The total is $11.50.

**Problem 2.** Which `max_list_cost.amount` expresses $12: `"12"`, `"12.00"`, `"01200"` or `"1200"`?
*Solution.* `"1200"`. The unit is cents, so `"12"` is twelve cents. Decimal forms are rejected, leading zeros are not allowed, and the integer string must be above zero.

**Problem 3.** The cap is $12.00 and the reported `list_cost` is $12.00. Has the session paused?
*Solution.* Not necessarily. An exact cost of $11.997 rounds to $12.00, and enforcement uses the exact amount. The reliable signals are `stop_reason: budget_reached` and the 400 on a `user.message`.

**Problem 4.** Three threads are running when the cap is crossed. How far over can the cost go?
*Solution.* The check happens before each model request, and a request that crosses the cap completes, so the excess is at most one model request per running thread: three here. With async tools, open scripts and calls can continue and add more.

**Problem 5.** A session capped at $40.00 has consumed exactly $11.50. Are new caps of `"2000"` and `"1150"` accepted?
*Solution.* `"2000"` is accepted, because a cap may be lowered. `"1150"` is not strictly greater than the consumed cost, so it fails with 400 `budget.max_list_cost must be greater than the session's consumed list cost`.